Dropping to a lower effort level won't make `thinking: {type: "disabled"}` valid on Claude Fable 5.2: the 400 error appears at every level. That differs from Claude Opus 5, where the setting works as long as effort is `high` or below. Claude Fable 5.2 always runs adaptive thinking, in which the model decides when and how much to think. A migrated request should omit the disabling field and rely on a lower effort level to keep token use down.